Values captured at the start of a stream describe the first attempt, even if another model finishes the reply. When a refusal interrupts a Claude API stream partway under the server-side fallback beta, the opening `message_start` event has already named the requested model, and it is also the origin of `usage.service_tier`, `usage.inference_geo` and `usage.speed`. To learn which model continued, wait for later events. Two places hold the answer: the `fallback_message` entry in the final `message_delta`, and the last `fallback` block's `to.model`.